**Questions and answers about Desktop Commander**

*What is Desktop Commander?*
It is an extension with a listing on the Claude marketplace. It opens the files and the terminal of a user's local machine to Claude, and the user then builds, explores and automates by describing tasks in natural language.

*What does it claim about technical skill?*
The marketplace listing claims that the extension bridges technical skill gaps. The means it describes is full command-line power, delivered through an interface that understands the user's intent and handles complexity automatically. The listing's own phrase for that power is "full command-line superpowers."

*Which tools relate to searching?*
Four tool names concern search: `start_search`, `get_more_search_results`, `stop_search` and `list_searches`. Starting a search, getting more results, stopping a search and listing searches each have a separately named tool.

*Are there tools for configuration?*
Two appear in the tool list: `get_config` and `set_config_value`. The first name refers to getting the configuration and the second to setting a configuration value.

*Is there anything for looking at usage?*
The tool list includes `get_usage_stats` and `get_recent_tool_calls`. Together with `get_config` and `set_config_value`, they make up Desktop Commander's four configuration and usage tools.

*Does the marketplace listing explain each tool?*
It presents the tools as a list of names, with no parameters or individual descriptions beside them.